# Five trust-domain mistakes when federating Idira SWA to the Claude API

With Workload Identity Federation, a workload exchanges the JWT-SVID (a short-lived token) that Idira Secure Workload Access (SWA) issued for an Anthropic access token. These errors concern the SWA trust domain and its registration as a federation issuer.

1. **Registering the discovery URL as the issuer.** The Secrets Manager API returns `jwt.discovery_endpoints.oidc_discovery_url`. The issuer URL is that value with the trailing `/.well-known/openid-configuration` removed.

2. **Dropping a header from the lookup.** The request to `https://<tenant-subdomain>.secretsmgr.cyberark.cloud/api/swa/trust-domains/<trust-domain-name>` carries both `Authorization: Token token="<Secrets Manager access token>"` and `Accept: application/x.secretsmgr.v2+json`.

3. **Testing reachability from inside.** The test is meant to confirm that Anthropic can fetch the public keys, so request the OpenID Connect discovery document from outside your network and send no credentials.

4. **Stopping at a successful response.** Two more checks remain. The document's `issuer` has to equal your issuer URL exactly, and its `jwks_uri` has to return a `keys` value that isn't empty.

5. **Leaving long token lifetimes in place.** Anthropic's default is to reject JWT-SVIDs that live beyond 3600 seconds. Set `jwt.token_ttl` on the trust domain to `3600` or less first.

With those settled, the issuer registration needs a name, the issuer URL and `discovery` mode. For tenant `acme` and trust domain `prod.example.com`:

```json
{
  "name": "swa-prod",
  "issuer_url": "https://acme.secretsmgr.cyberark.cloud/api/swa/trust-domains/prod.example.com",
  "jwks": { "type": "discovery" }
}
```

Enter these values in the Claude Console wizard or send them to the Admin API; they are identical either way.